**The five message thread error codes**

`thread_not_found`, `thread_fingerprint_mismatch`, `thread_already_continued`, `thread_continue_in_flight`, and `thread_unsupported_request` are the error codes for message threads, the beta Claude Messages API feature that keeps a conversation on the server. All five come back before the model runs. A request that fails this way consumes no tokens and leaves both the thread and its expiry time as they were. The single 404, `thread_not_found`, has `error.type` set to `not_found_error`. The four 400 errors have `invalid_request_error`. The code itself is in `error.details.error_code`.